**Shared rules versus group-specific details in MCP**

Rules that hold for all Model Context Protocol (MCP) working groups and interest groups are set out in "Working Groups and Interest Groups", and an author should not copy them into the document for an individual group. What that document covers is limited to why the group exists (mission), its scope, who leads it, its membership and how it operates. This per-group document is the group's charter, written from the MCP group charter template.